**So `is_error` basically means "automatic retry"? I'd expect Claude to always call the tool again.**

A retry is only one of three possible responses. `is_error` is a flag on a `tool_result` block in the Claude API that marks a tool call as failed. A model such as `claude-opus-5-6` receives that flag together with the error text and responds to what they say. It can call the tool again with corrected input, it can ask the user for clarification, or it can explain the limitation.

An example of a non-retry: when a calendar tool answers "Too many attendees (max 10)" for a 15-person meeting, the expected reply from `claude-opus-5-6` states the cap and offers the user options. Your loop should keep checking `stop_reason` rather than assuming another tool call follows.